**Allowlist has our main Git host, and that works. A repo on our second host fails with a 400 about `github.com`. Bug in self-hosted Claude Managed Agents?**

The wording is misleading, but the rejection is expected. A self-hosted Claude Managed Agents server returns a `400` for any repository URL whose host is missing from `git.allowed_hostnames`, the list of Git hosts that a session's repositories can be on. That error says the URL must be on `github.com` even when your list names other hosts.

Read it as "host not listed". Add the second hostname as its own entry, spelled exactly, because entries have no wildcards and don't cover subdomains. Then restart the servers so that the edited settings file takes effect.